**Anthropic Java SDK 2.14.0**

Anthropic Java SDK 2.14.0, dated 2026-02-07, added API support for speed mode, which was the one feature listed for that release. It shipped two days after 2.13.0 (2026-02-05), the version that added Claude Opus 4.6 and adaptive thinking. The next release of anthropic-sdk-java, 2.15.0, followed on 2026-02-19.